A technical writer named Hana pastes a link into Claude Code and asks for a summary. The request fails, and she starts drafting a message to the website's owner to ask whether their server is down or turning her away.

She should read the error before sending anything. Claude Code retrieves pages with its WebFetch tool, and a domain safety check can refuse a host. Claude Code 2.1.359, released on January 5, 2027, improved the WebFetch error for that case. The message states two things: Claude Code itself blocks the host, and the site was not contacted.

When Hana sees that wording, the owner has nothing to investigate, because their server never received her request. The refusal came from Claude Code. Running `claude --version` shows her which version she has installed.